**Which copy of a member's skill do I configure for everyone?**

*A member of our Claude Enterprise organization published his skill. I assumed the row labeled Member in the plugins list is the one I should turn on for everybody, since he made it. Right?*

No, it's the other one. In **Organization settings > Plugins**, the published copy of a member's skill or plugin is the one that is not marked **Member**. That unmarked copy is what an Owner configures for the whole organization, on Team and Enterprise plans alike. Open the menu at the end of its row, select **Default access**, and choose **Added by default** or **Required**. When your settings have one **Plugins & skills** page, look in its **Inventory** tab, where the choices are **Installed by default** and **Required**.